Camille wants her on-call channel pinged when someone removes or replaces the destination for Office agents telemetry, but not for every small edit to those settings. Her current alert fires on all of them.

The Claude Compliance API feed (`GET /v1/compliance/activities`) lets her be selective. In the `org_office_agents_otlp_settings_updated` activity, `otlp_endpoint_change` describes what happened to the OpenTelemetry export endpoint. It is `"set"` when an endpoint is saved where there was none, `"changed"` when a saved endpoint is replaced by a different value, `"cleared"` when a saved endpoint is removed, or `"unspecified"`. It is null if the update did not modify the endpoint. Her Python filter becomes:

```python
if activity.get("otlp_endpoint_change") in ("changed", "cleared"):
    print("Office agents OpenTelemetry endpoint:", activity["otlp_endpoint_change"])
```

The alert cannot quote the old or new address, since the endpoint value is never included.